Member Access, found in **Organization settings > Claude Tag**, determines who can use Claude Tag, the beta Slack integration for Team and Enterprise plans. It has three modes: open to anyone in the Slack workspace, open to any member of your Claude organization, or only members whose role allows it. The third mode is role-based access and is available on the Claude Enterprise plan. Whichever mode is chosen applies to channel mentions and direct messages alike.